**Reading wiring diagrams and clicking through old software**

At a theater-lighting rental company, staff photograph hand-drawn rigging plans and then retype the equipment into a booking program. A developer wants software to do both jobs and, ideally, to draw a cleaned-up plan.

Two of the three wishes match typical uses of Claude Opus 5.6 (`claude-opus-5-6`). Vision-heavy workflows cover reading the photographed plans, and computer use covers operating the booking program. The model's other typical uses are multihour autonomous coding agents, large-scale refactoring and complex systems engineering.

The third wish runs into a limit. Claude Opus 5.6 takes text and images as input but produces only text. It can return an equipment list or a written description of the rig, but not a picture, so the developer needs separate drawing code to render the cleaned-up plan from that text.